When someone wants a reported bug set aside on a pull request reviewed by Claude's pull request review crew (`pr-review-crew` in anthropics/claude-quickstarts), their repository access decides whether they can. Read or triage access is not enough, and bots are excluded. A person with write, maintain or admin access qualifies, even when that person authored the pull request. They do it by posting a comment that opens with the dismiss command and the finding's name, such as `/crew dismiss B2`, and then gives a reason.